Free Cash Flow (FCF) as Operating CF - CapEx, meaning operating cash flow less capital expenditure, is one of the definitions that a comparable company sheet should spell out in its notes. The notes should also say how EBITDA was calculated (the listed methods are Gross Profit + D&A, or Operating Income + D&A, with D&A meaning depreciation and amortization), explain special metrics like Rule of 40 and FCF Conversion, and define last-twelve-months (LTM) and compound annual growth rate (CAGR) periods. The requirement comes from Anthropic's comps-analysis skill in the market-researcher plugin of its financial-services GitHub repository.